**Where the Anthropic TypeScript SDK's truncated-JSON code comes from**

For parsing JSON that ends early, the `anthropics/anthropic-sdk-typescript` repository on GitHub includes a copy of an existing npm package in its own tree, a practice called vendoring. That copy was updated to use TypeScript, and one of its files, `parser.ts`, was modified locally. The upstream package is named `partial-json-parser`. Anyone reading the code of `@anthropic-ai/sdk`, the Anthropic SDK for TypeScript, finds the adapted version under `src/_vendor/partial-json-parser`.